A task chosen for automation can still seem too large to tackle, even when it is familiar, repetitive work. One way through is to treat Claude as a thought partner and work with it to divide the problem into steps. Anthropic field marketer Adam Ward recommended this to Claude Code beginners on August 24, 2026, as part of his first best practice, which is to start small with something already done by hand.